**Apollo sequence-load: what's the order of operations?**

The `sequence-load` skill in the Apollo plugin for Claude Code and Cowork works through eight steps to load leads into an Apollo.io outreach sequence:

1. Parse the input.
2. Find the sequence.
3. Get the email account to send from.
4. Find matching people.
5. Enrich the leads and create contacts.
6. Add the contacts to the sequence.
7. Confirm enrollment.
8. Offer next actions.

The sequence and sending account are therefore settled before the people search begins, and contacts are created before anything is added to the sequence.